A university teaching assistant maintains a course repository with a mix of material: assignment solutions in Go, grading scripts in Python, and handouts in Markdown. Before recommending a Claude Code add-on to students, he wants to know which of these files it will actually cover.

The add-on in question is gopls-lsp, a plugin in Anthropic's claude-plugins-official repository that gives Claude Code a Go language server for code intelligence, refactoring, and analysis. Its README lists the supported extensions, and there is one entry: `.go`.

The answer for his repository follows from that list. The Go assignment solutions, saved as `.go` files, fall within what gopls-lsp supports. The Python scripts and Markdown handouts use extensions that the plugin's list does not include. He tells students that gopls-lsp is the plugin for their `.go` source files.